**How to save and share a contact with Bondery for Claude**

Two skills in the Bondery plugin, a personal relationship manager (PRM) available in the Claude marketplace, put information into Bondery or send it to other people. They are remember and share-person, two of the plugin's six skills alongside catch-up, get-to-know, onboarding and reach-out. The plugin also includes a Bondery connection to api.usebondery.com.

*Saving a person, a conversation or a note*

1. Confirm that the plugin has Full access, which the remember skill needs.
2. Use remember to store the person, conversation or note.
3. Expect a search before the save. The skill looks first so that a duplicate is not created.
4. Take care with important dates. The skill replaces them as a whole list, so include every date you want the person to keep.

*Emailing a contact card*

1. Check for Full access again, because share-person requires it as well.
2. Use share-person and name the recipients, who can be one person or several.
3. Read the preview of the card's fields, which the skill shows first.
4. Confirm both the recipients and the fields. The skill waits for that confirmation.

Each skill has a step that precedes its main action: remember searches before it saves, and share-person previews before it emails.